# Before round 1: a pre-registration checklist for reducing Claude API cost

This checklist assumes an eval that scores quality for the Claude-powered app. The search tests cells, each a model tier paired with an effort level, to find the cheapest one that matches the current baseline.

**1. Fix the quality floor and write down why.** The baseline's best repeat is one example of a valid floor. The baseline mean, read off after results arrive, is not. One measured migration registered its floor above the baseline mean on purpose: a single-repeat score at or slightly under the mean is as likely to be below baseline as level with it, so it cannot count as evidence of parity.

**2. Lay out the grid and its two outside cells.**
- Entry point: the highest cost-plausible new-generation tier, at low effort.
- Above the grid: the frontier tier's low-effort cell, an extension used only after a fail.
- Below the grid: the old model at low effort, the round-0 diagnostic run before the grid spends anything.

**3. State the movement rules.** A pass leads down one tier, and a fail leads to higher effort. The cost of the incumbent, the passing cell that currently leads, is written c* and prunes the remaining cells.

**4. Commit to second runs.** A cell about to be promoted with a margin inside the noise bar (the spread seen across baseline repeats) is run again, giving n >= 2, before c* changes. The reason is on record: an 11-of-20 pass was later followed by 6 of 20 on the identical configuration.

**5. Record the cost-plausibility screen.** Note its verdict on which tiers belong in the grid, and the basis for that verdict.